The person who sets limits for a documentation agent is facing an empty file. He has to write down the most network access the agent may ever hold, and he wants a form that can be checked automatically.

That file is the ceiling (`ceiling.yaml`) in the openshell-policy quickstart of anthropics/claude-quickstarts. NVIDIA OpenShell's prover, `openshell-prover`, compares each sandbox policy against it, so the quickstart advises writing it the way the prover can compare it. Binaries are exact, and so are hosts. Rules use `protocol: rest` with `enforcement: enforce`. Wherever a host serves more than the agent needs, the rule names explicit methods and paths.

After every edit he signs the ceiling and checks it:

```sh
make sign PROFILE=<name> KEY=<file> SIGNER=<you@corp>
make check
```